**Q: A customer we've served with Enterprise Frontier Safeguards for a while isn't on the latest eligibility list. I assume we have to cut them off?**

Not for that reason alone. Eligibility for Enterprise Frontier Safeguards (EFS) carries over from when you first served the customer with it. If they were eligible then, they remain eligible after dropping off the list, unless Anthropic tells you something different.

The newest list matters for customers your platform hasn't yet given the eligibility mark. Check whether a new version of the eligibility list has come out, and evaluate those unmarked customers against it.

Approval is a separate matter. Anthropic can withdraw it, so keep reading `programs.efs` on each customer's user profile.